**Running a Fable model in Claude Code**

Developers who want a Fable model in Claude Code have three supported versions to choose from. For Fable 5, the identifier is `claude-fable-5`. Fable 5.1 goes by `claude-fable-5-1`, and Fable 5.2 is selected with `claude-fable-5-2`. To make Fable 5.1 the default for future terminal sessions in zsh, for example, add its identifier to the shell config file:

```bash
echo 'export ANTHROPIC_MODEL="claude-fable-5-1"' >> ~/.zshrc
```